Multi-step attack paths in GitHub or Azure DevOps repositories are the target of a security product that joined Claude Marketplace on November 4, 2026. The review runs on a secure copy of the repositories and relies on Anthropic's frontier AI models. Security and engineering teams get help ordering issues by severity, and critical issues that have been confirmed can become tracked tickets. Anthropic's announcement calls the product Rubrik Code Guardian, from Rubrik.